Devon, a former IT technician now in law school, added his cloud drive to a settings file weeks ago and never signed in. He wants to know whether his study assistant will notice, or will cheerfully report that everything is hooked up.

The cold-start-interview skill of the law-student plugin, in Anthropic's claude-for-legal repository, separates two states. A connector listed in `.mcp.json` is *available*. A connector that actually responds is *connected*. The skill warns that confusing them "destroys trust."

It therefore tells Claude to test where possible by calling a simple MCP tool, such as a list or a search, and to report ✓ only on a successful response. Configuration alone never earns the ✓. Devon's entry in `.mcp.json` isn't enough by itself. After fixing a connector, he can repeat just this check:

```
/law-student:cold-start-interview --check-integrations
```